A food bank's volunteer-shift finder switches to a backup model whenever its main one is busy. Browsing works on the main path, but on the backup path every request fails at once, without a single page being opened.

The browser use tool works only with certain models. When a request pairs `browser_toolset_20260801` with a `model` that doesn't support the toolset, the Claude API returns `invalid_request_error` before Claude runs. No error result from the application's browser code is involved; the request itself needs changing.

The supported models are `claude-fable-5-2`, `claude-mythos-5-2`, `claude-fable-5-1`, `claude-mythos-5-1`, `claude-fable-5`, `claude-mythos-5`, `claude-opus-5-6`, `claude-opus-5-5`, `claude-opus-5`, `claude-sonnet-5-6`, `claude-sonnet-5-5`, `claude-sonnet-5`, `claude-haiku-5-5`, and `claude-opus-4-8`. The developer should pick the backup from that list for any request that includes the toolset.